**Q: If I send a prompt right after launching Claude Code and my MCP server hasn't finished connecting, does Claude just go ahead without its tools?**

No. When your request needs tools from a Model Context Protocol (MCP) server that is still connecting in the background, Claude in Claude Code waits for that server before it continues.

The mechanism depends on your configuration. Tool search, in which Claude finds tools through a `ToolSearch` call, is the default, and there the wait takes place inside that `ToolSearch` call. In a configuration without tool search, such as one with `ENABLE_TOOL_SEARCH=false`, Claude uses the `WaitForMcpServers` tool for the wait.